Pointing older extended thinking code at Claude Haiku 5.5 fails with a 400 error if the request still carries a fixed thinking budget. The field responsible is `budget_tokens`, which the Claude API rejects for this model. Removing the budgeted `thinking` setting does not cost the request its thinking, since Claude Haiku 5.5 thinks by default. Adaptive thinking is the only thinking mode that the model offers.